Nine sections make up the standard private equity investment committee memo described in one of Anthropic's financial-services skills. The memo starts with the Executive Summary (I) and ends with the Recommendation (IX). Between them come Company Overview (II), Industry & Market (III), Financial Analysis (IV), Investment Thesis (V), Deal Terms & Structure (VI), Returns Analysis (VII) and Risk Factors (VIII). This ordering comes from the ic-memo skill in the anthropics/financial-services repository.